**Refreshing a stale marketplace catalog in Claude Code**

An outdated local copy of the official marketplace catalog can stop Claude Code from locating the skill-creator plugin. Entering `/plugin marketplace update claude-plugins-official` refreshes that copy, and the install with `/plugin install skill-creator@claude-plugins-official` can then be attempted again. Try this when the failure reads `Plugin "<name>" not found in marketplace "claude-plugins-official"`. A stale catalog is a possible cause and not a certain one, so the same message may return on the retry.